**What Claude's sensitivity label blocking depends on**

Claude's sensitivity label blocking, an Enterprise public beta announced on November 18, 2026, relies on the labels that Microsoft and the document report. It stops Claude from reading Microsoft 365 files and email carrying chosen Microsoft Purview sensitivity labels, but content that is unlabeled or mislabeled may not be blocked. Anthropic states that the feature "supplements, and does not replace, your organization's own data protection controls."